**Which Claude model IDs can go in `model` when I use the OpenAI SDK? I heard it's only the Opus line.**

The range is wider than Opus. Anthropic's OpenAI SDK compatibility layer, a stable Claude API feature, supports these models:

- **Fable:** `claude-fable-5-2`, `claude-fable-5-1`, `claude-fable-5`
- **Mythos:** `claude-mythos-5-2`, `claude-mythos-5-1`, `claude-mythos-5`, `claude-mythos-preview`
- **Opus:** `claude-opus-5-6`, `claude-opus-5-5`, `claude-opus-5`, `claude-opus-4-8`, `claude-opus-4-7`, `claude-opus-4-6`, `claude-opus-4-5-20251101`
- **Sonnet:** `claude-sonnet-5-6`, `claude-sonnet-5-5`, `claude-sonnet-5`, `claude-sonnet-4-6`
- **Haiku:** `claude-haiku-5-5`, `claude-haiku-4-5-20251001`

Copy the IDs exactly. Two of them, `claude-haiku-4-5-20251001` and `claude-opus-4-5-20251101`, are listed with a date suffix, and the rest are not. Supported models can still differ in behavior. For example, Claude 4.7 and later models and Claude Mythos Preview return a 400 error for a `temperature` below 1.